Months of Claude message batches have accumulated for a PHP tool that tags photos for a stock-image library. The developer needs to match every batch ID against a local table, and raising the page size by guesswork feels fragile.

List methods in the Claude API are paginated, and the Anthropic PHP SDK attaches an auto-paginating iterator to each list response. Looping over `pagingEachItem()` makes further network requests as needed and yields the items of the current page and of every later page:

```php
$client = new Client();

$page = $client->beta->messages->batches->list(limit: 20);

foreach ($page->pagingEachItem() as $item) {
    echo $item->id, PHP_EOL;
}
```

No code has to ask for the next page. If the tool only wants what the first call returned, `foreach ($page->getItems() as $item)` covers the current page alone.